**A classifier reached its run limit** is a title on the **Claude Approvals** check, which reports who still has to approve a GitHub pull request. The title can also carry your classifier's name, as in **repo/change_risk reached its run limit**. To try again, push a change to the diff or post this comment:

```
@claude approvals rerun
```

Be aware that a rerun can discard the result of every classifier, including the ones that were passing.